**Created, updated, rotated, deleted: Bundle credential events**

`ccr_agent_proxy_credential_created` means a credential was added to a Claude Tag Bundle. `ccr_agent_proxy_credential_updated` means its name, hosts or `auth` changed. `ccr_agent_proxy_credential_rotated` means its secret was replaced outside the API, and `ccr_agent_proxy_credential_deleted` means it was deleted. All four are Activity Feed events. The API in question is the Claude Tag API, in beta for Claude Enterprise organizations only.